Suppose a student lists Secured Transactions as a weak essay subject but is sitting the NextGen Bar Exam, which does not test it on its own. Claude is instructed to point out the mismatch and let the student decide between skipping the subject, drilling it anyway, or working on the UCC Article 9 concepts that may show up in integrated NextGen questions. The flag applies to any listed weak subject that falls outside the student's exam, under the `bar-prep-questions` skill of Anthropic's claude-for-legal law-student plugin.